A cloud scheduled task, meaning a Claude Code run hosted in the cloud, can be made to start when something like a GitHub event occurs. Doing so means linking an event source to an existing task, with a `body` that identifies the source, which events count and which task they fire. From Claude Code v2.1.225 onward, the `RemoteTrigger` tool does this when its `action` is `"create_webhook_trigger"`, a value in the TypeScript Agent SDK's `RemoteTriggerInput`.